**What are the event-picking methods on a C# stream event?**

*I'm writing a dispatcher for Claude API streaming events with the C# SDK. What's the list of methods for telling event kinds apart, and is there a naming pattern?*

`RawMessageStreamEvent`, the item type you get when iterating `client.Messages.CreateStreaming(parameters)`, has six TryPick methods:

- `TryPickStart`
- `TryPickDelta`
- `TryPickStop`
- `TryPickContentBlockStart`
- `TryPickContentBlockDelta`
- `TryPickContentBlockStop`

The pattern is that the method names drop the `Message`/`Raw` prefix. That is why the first three are so short: the stop check, for instance, is `TryPickStop`, and `TryPickMessageStop` does not exist. Take care to keep `TryPickDelta` and `TryPickContentBlockDelta` apart, since streamed text is read through `TryPickContentBlockDelta` followed by `delta.Delta.TryPickText`.